Claude 3 Haiku was the model AppFolio turned to after its initial generative AI solution responded slowly and adoption dropped off. Testing had shown that response latency was affecting user engagement. Teddy Ho, AppFolio's Principal Product Manager, said in Anthropic's case study that Haiku, paired with changes to AppFolio's infrastructure, allowed a big revamp of the experience, particularly latency. "We almost tripled our adoption," Ho said.